**Q: The Botify plugin for Claude is just one SQL skill, right?**

No, it has two skills. The Botify plugin in the Claude marketplace includes `botify-mcp` and `botify-tables-sql`, and only the second is about SQL. The `botify-tables-sql` skill queries Botify's data warehouse with BigQuery Standard SQL. The other one, `botify-mcp`, covers how to call the tools of Botify MCP correctly, including running one tool across many URLs with `batch_run`. Both skills work through Botify MCP, the connection that, per Botify's listing, links AI assistants straight to Botify.